Before phoning a stranger, a sales rep at a family-run sign company likes to have four answers: why call this week, how to get through, where the reason came from, and whether anyone can introduce her.

The XLSX prospect list produced by the lead-finder skill in Anthropic's Small Business plugin has a column for each, as defined in the skill's output template. "Why now" holds the signal, meaning the trigger for reaching out, in one sentence with its date. "Contact route" holds an email, a phone number, or the path to find one. "Signal source" records where the trigger came from, with a link where one exists. "Warm path" records a shared customer or connection, if there is any.

She reads the first two to plan the call. The other two belong to the columns the template treats as evidence.